A training lead at an accounting practice, Devraj, ran a workshop on Office Agent and now wants to see whether individual staff used it afterward, and in which Office products. His question is about people, one day at a time.

In the Claude platform's beta organization Analytics API, the per-person view comes from `BetaAnalyticsOfficeMetrics`, which holds Office Agent activity metrics for a single user on a given day, broken out by Office product. Its companion, `BetaAnalyticsOfficeProductMetrics`, holds those same single-user, single-day Office Agent metrics within one Office product. Devraj should be careful not to confuse these with the similarly named connector types, `BetaAnalyticsConnectorOfficeMetrics` and `BetaAnalyticsConnectorOfficeProductMetrics`, which describe a single connector on a given day. The types without `Connector` in the name are the ones scoped to a user.